`usage.cache_read_input_tokens` at or near zero needs the cache diagnostics result beside it before it points anywhere. Take a Claude Messages API turn sent with a real `previous_message_id`. A `*_changed` type in `cache_miss_reason` says the request differs from the previous one, and the cause named by `type` is what to fix. With `diagnostics: null`, the two requests match and there was no prompt cache entry available to read. The fragment below shows the first reading:

```json
{
  "usage": { "cache_read_input_tokens": 0 },
  "diagnostics": {
    "cache_miss_reason": {
      "type": "system_changed",
      "cache_missed_input_tokens": 41850
    }
  }
}
```